Finding out whether a tour has openings on a particular date and at a particular time calls for live availability data. A traveler using Claude can look this up by date and time slot, with options for both adults and children included. The plugin that performs this check is Civitatis, which is listed in the Claude marketplace for searching, planning and booking tours and activities.